**An end customer asked us to erase their data, and their Claude Platform user profile has its own workspace. Can I archive it today and clear the files out next week?**

Reverse that order. Archiving a workspace leaves its files and message batch results undeleted, and once it's archived you can neither download nor delete them. Since archiving can't be undone, anything you postpone stays out of reach. Deleting the user profile afterward doesn't help, because that delete doesn't remove data stored in workspaces.

While the workspace is still active, copy out whatever you still need and delete the files and batch results that you have to erase. Archive it only after that, and then delete the user profile.